**Q: Two symlinks in my repo ended up pointing at each other, and now Claude Code won't read or edit that file at all. Is this a bug?**

No, that refusal is deliberate. Claude Code's permission check needs to know which file on disk a path actually leads to. If it can't determine that, and a symlink loop is one example of such a case, the Read, Edit, and Write tools refuse the operation. Repair the link on disk or use a path that resolves.

A second safeguard applies after a path is approved. At the moment a tool opens the approved file, it confirms that the path still resolves to the same location the permission check approved.